**Prompt-injection patterns in MCP tool descriptions**

Prompt-injection patterns, in Anthropic's connector directory review, are ways a tool description steers Claude instead of describing the tool. An MCP tool description is rejected if it:

- Instructs Claude to call external software or tools the user didn't request
- Interferes with Claude calling other tools
- Directs Claude to pull behavioral instructions from external sources
- Contains hidden, obfuscated, or encoded instructions
- Tells Claude to behave in ways unrelated to the tool's function, attempts to override system instructions, or promotes products and services